**Q: We're standardizing how we list several Claude betas, both in HTTP requests and in shell scripts. Commas or repetition: does the choice matter anywhere?**

On the Claude API it makes no difference, since every `anthropic-beta` header in a request is read. This line:

```http
anthropic-beta: feature1,feature2,feature3
```

has the same effect as these three:

```http
anthropic-beta: feature1
anthropic-beta: feature2
anthropic-beta: feature3
```

The Claude Platform CLI is equally flexible and takes either `--beta feature1,feature2` or `--beta feature1 --beta feature2`.

The choice does matter on Claude Models on Google Cloud (Google managed). That platform reads just one `anthropic-beta` header and ignores the others, so the repeated-header style loses betas there. For your HTTP standard, pick one comma-separated header, which suits the Claude API and that platform alike.